After a restart of the Claude Managed Agents dispatcher, an existing SandboxClaim has one of four outcomes. It is deleted when the API reports its session terminated or missing. Its sandbox is suspended when the worker in the pod of the last recorded work-item handoff has exited. That pod is watched when its worker still runs. Otherwise, for example when the pod is gone or no handoff was recorded, the claim is watched until the session's next pod appears. `cma-dispatcher serve` does this once per process, for all claims carrying `anthropic.com/session-id`.